Two overlaps turn up when a developer audits the tracing in a Python help-desk ticket router. A monitoring library already traces one of the Claude clients, and the HTTP layer's instrumentation already sends tracing headers for another.

The Anthropic SDK's OpenTelemetry support has a separate switch for each case. Where another library traces the SDK, she turns off spans (the per-request trace records) for that client alone:

```python
quiet_client = Anthropic(open_telemetry=False)
```

Where only the headers overlap, disabling spans would remove more than she intends. Turning off `propagation` stops the SDK from sending trace context and baggage headers, and the spans keep coming. She can do this with the option in code or with `ANTHROPIC_OPEN_TELEMETRY_PROPAGATION=false`, which applies only when the client is not passed `open_telemetry`. Every SDK offers `propagation` except C#.